**Q: I'm making an architecture diagram with the Playground plugin. Does it tell me how to color the boxes, or is that up to me?**

It gives you a palette. The code-map template (`code-map.md`) belongs to the playground skill in Anthropic's Playground plugin, in the GitHub repository anthropics/claude-plugins-official. It describes interactive HTML pages that draw a codebase as nodes (rounded rectangles for components) and connections on an SVG canvas. The template defines a layer color palette for a light theme, with one node fill color for each of six architecture layers: Client/UI is #dbeafe, Server/API is #fef3c7, SDK/Core is #f3e8ff, Agent/Logic is #dcfce7, Data is #fce7f3 and External is #fbcfe8. A component's fill therefore shows which layer it belongs to.